**Rate limits and parallel summarization requests**

Anthropic's rate limits determine the maximum number of Claude API calls that can be performed in parallel. They matter for legal summarization because Claude might need up to a minute to summarize a long document with a large number of tokens. With a large document collection, sending calls in parallel lets the summaries finish within a reasonable timeframe. A developer who plans such a job, for example with Claude Opus 5.6 as the recommended starting model for legal summaries, should consult the rate limits to see how many calls can run at once.